A warehouse software engineer has Claude checking stock levels through his own functions. His first call works, but he is unsure what the second call needs: only the lookup output, or everything again?

The Claude Cookbook's example of extended thinking with tool use answers this for Claude Sonnet 5.5 and the Anthropic Python SDK. The follow-up request repeats the first request's settings and sends the whole history, held in `full_conversation`: the user's question, the unchanged assistant turn and the tool results.

```python
MODEL_NAME = "claude-sonnet-5-5"
MAX_TOKENS = 16000
EFFORT = "xhigh"

response = client.messages.create(
    model=MODEL_NAME,
    max_tokens=MAX_TOKENS,
    thinking={"type": "adaptive", "display": "summarized"},
    output_config={"effort": EFFORT},
    tools=tools,
    messages=full_conversation,
)
```

Thinking tokens count toward `max_tokens`, so leave headroom. Keep `tools` the same as well: on Claude Sonnet 5.5 a thinking block is bound to the system prompt, tools array and earlier messages that produced it. Accounts created on or after August 31, 2026 get a 400 by default for replaying a block after changing any of those.